When should an endpoint acknowledge a Zoom webhook event? Once the event is safely held, either by a durable enqueue (placing it on a queue that event processors read) or by local persistence, the endpoint should always answer with HTTP status `200`. That is the webhook ingestion minimum in the Zoom plugin for Claude, set out in its guide "Automatic Skill Chaining: REST API + Webhooks". The same guide's reference architecture places a queue between webhook ingress and the event processors.